The audit logging hook in plugin-dev's hook-development advanced reference (`anthropics/claude-plugins-official`) is a Claude Code script that appends one line to `~/.claude/audit.log` each time it runs. The line is pipe-separated and holds four fields: a timestamp from `date -Iseconds`, the value of `$USER`, the tool name and the full hook input. The script then exits 0.

```bash
#!/bin/bash
input=$(cat)
tool_name=$(echo "$input" | jq -r '.tool_name')
timestamp=$(date -Iseconds)

# Append to audit log
echo "$timestamp | $USER | $tool_name | $input" >> ~/.claude/audit.log

exit 0
```